**Which Claude SDKs can execute Managed Agents custom tool calls for me, and does the helper respect denials?**

The Python, TypeScript and Go SDKs include a session tool runner that runs custom tool calls, the calls your application is responsible for, on your behalf. It skips denied and closed calls, serves subagents, reconnects, and retries its sends.

The SDK version matters for denials. In an older SDK, the session tool runner or the environment worker can run every call, even a denied one. Move to the latest SDK first, and only then set a `permission_policy` of `auto` or `always_ask` on a tool that either of them serves.